**`BrowserToolsetConfigs`**

`BrowserToolsetConfigs` is the Claude Messages API object that holds per-member configuration for `browser_toolset_20260801`. A member is one tool in the toolset, such as `scroll` or `wait`. The object has one optional field for each member tool, and each field is keyed by the member name. That key is the same name carried by the member's `tool_use` blocks, so a block with `name: "wait"` corresponds to the key `wait`.